As a chat with Claude grows turn by turn, the application needs to know whether the next request still fits the model's context window, and a busy service also needs to stay inside its usage tier. Both questions can be examined before anything is sent by measuring the request first. Claude's token counting endpoint, `/v1/messages/count_tokens`, takes the same structured inputs as message creation and returns an estimated input token total, which can be off from actual usage by a small amount.